`BetaCountTokensContextManagementResponse` is an object type in the Claude API's beta Messages reference, which also documents the token counting endpoint `POST /v1/messages/count_tokens`. The object has a number field named `original_input_tokens`. That field gives the original token count before context management was applied.

```
BetaCountTokensContextManagementResponse object
  original_input_tokens: number
```